# Pre-mortem: how an overnight data import could fail

Suppose an import runs in a Claude Managed Agents cloud environment with async tools (beta, header `managed-agents-2026-04-01`). The agent starts three scripts on one thread, and each makes `bash` calls. One call launches a helper in the background:

```bash
cd /work/import && ./cache_server.sh &
```

**Risk 1: a small script is ended.** The three scripts draw on a shared memory limit that includes the scripts, their data, and their open calls. Heavy memory use by other threads or sessions can lower it. When the total passes the limit, the server ends at least one script, closes its open calls, and returns an error to the agent. The ended script may be a different one from the script that passed the limit. *Mitigation:* make every script's work restartable.

**Risk 2: debris blocks the retry.** A script ended at the memory limit, or ended by the agent, takes its running command with it, plus the background processes that command started. The command cannot tidy up. *Mitigation:* look for stale locks and partly written files before resuming.

**Risk 3: the helper vanishes or lingers.** A background process does not hold the thread in `running`. It can stop once the sandbox has received no calls for a few minutes, even if a script remains open. It can also survive the call's timeout or an interrupt. *Mitigation:* check whether the helper is alive before using it or starting a second copy.

**Risk 4: a command runs in the wrong directory.** The thread's scripts share a shell, so a directory change or an environment variable can carry into another script's call, and a restart can erase it at any time. *Mitigation:* set both in each call.